Programmatic tool calling ships on four platforms: the Claude API, Claude Platform on AWS, Claude Models on Google Cloud (Anthropic managed), and Microsoft Foundry (hosted on Anthropic). The feature has Claude call your tools from code running in a code execution container, and each of the four platforms exposes it through the Messages API with stable status. The supported models are not identical everywhere. The Claude API lists 19, the Google Cloud and Microsoft Foundry offerings list 18 each, and Claude Platform on AWS lists 15.